Before forwarding a funding recap to the partners, an investment team's chief of staff notices a bright strip along the bottom of the slide and asks whether it was added by mistake. It was not. The funding-digest skill in the S&P Global plugin, published in Anthropic's anthropics/financial-services repository, makes an AI disclaimer mandatory in the footer of every slide it generates.

The disclaimer appears at the bottom as a prominent yellow banner with this exact text:

> Analysis is AI-generated — please confirm all outputs

The skill says the disclaimer is not optional and that the report is incomplete without it. The message matches the plugin's README, which states that generated outputs and data are not guaranteed to be correct. A slide from this skill that lacks the banner does not meet the skill's requirements.